**Since the EFS copies are encrypted and stay in our own buckets, and Google signed a BAA with us, PHI should be fine, shouldn't it?**

No. Enterprise Frontier Safeguards (EFS), in beta on Google Cloud's Agent Platform, must not be used for traffic that includes protected health information (PHI). That rule holds even when you have a Business Associate Agreement (BAA) with your cloud provider, so the agreement with Google changes nothing here. It is true that EFS stores encrypted copies of covered prompts and responses in Cloud Storage buckets in your project, but the prohibition applies to EFS with that design. Separately, a company that has a BAA with Anthropic cannot currently get EFS on this platform.